While testing network software, Farid needs to pre-approve an IPv6 address for the commands Claude Code runs in its sandbox. An IPv6 address is already full of colons, so he can't tell how to attach a port number to it without making the entry ambiguous.

Claude Code's `sandbox.network.allowedDomains` setting, which lists the hosts sandboxed commands may reach without a prompt, accepts IP literals, and IPv6 literals are written in square brackets. The port is optional and goes after the closing bracket. The entry `"[::1]"` allows every port on that address, while `"[::1]:443"` allows one port.

```json
{
  "sandbox": {
    "network": {
      "allowedDomains": ["[::1]:443"]
    }
  }
}
```

The block list, `sandbox.network.deniedDomains`, uses the same bracketed IPv6 syntax.